**Q: One convention applies to files spread all over our tree. Do I have to copy it into a dozen CLAUDE.md files?**

No. Claude Code has path-scoped rules for this case. A path-scoped rule is a file in `.claude/rules/`, inside the central `.claude/` folder at the repository root, and it has a `paths:` glob naming the files it applies to. It loads on demand, for instance when Claude uses the Read, Write, or Edit tool on a file that matches that glob.

Pick a path-scoped rule over a per-directory `CLAUDE.md` in two situations: when one rule covers many scattered paths, as yours does, or when you want all conventions kept in a single place. A per-directory `CLAUDE.md` is better when each directory's owners maintain their own instructions beside the code.